`--linearize` and `--optimize-level=all` are the two qpdf options that the pdf skill's REFERENCE.md in Anthropic's anthropics/skills repository lists for PDF optimization. It describes `--linearize` as optimizing a PDF for the web by linearizing it for streaming. It describes `--optimize-level=all` as removing unused objects and compressing. Each command takes an input file followed by an output file.

```bash
qpdf --linearize input.pdf optimized.pdf
qpdf --optimize-level=all input.pdf compressed.pdf
```